Priya is the only recruiter at a growing logistics firm, and her week mixes several jobs: finding candidates, mapping who reports to whom at other companies, and getting ready for calls. She also wonders whether a single tool could work with the customer database her sales colleagues use.

For her recruiting tasks, the FullEnrich plugin in the Claude marketplace includes 9 guided skills. They cover prospecting, CSV enrichment, outreach, sequences, meeting prep, talent sourcing, lookalikes, org charts, and optional CRM orchestration. Talent sourcing, org charts and meeting prep match her daily work most closely.

The CRM question comes with a condition. CRM orchestration in FullEnrich is optional, and what it orchestrates is a separately connected CRM MCP. To use that skill, Priya needs the CRM's MCP connected in addition to the FullEnrich plugin.